**Q: I assumed that persisting an effort level with `updateSettings()` would also bump the effort of the session I'm in. It doesn't seem to. What am I missing? (TypeScript Agent SDK)**

Saving and applying are separate steps. `updateSettings()` with the `"userSettings"` source (TypeScript SDK v0.3.277 or later) stores `effortLevel` on disk as the default for the session's current model, and the running session keeps the effort level it already has.

To change the live session as well, also call `applyFlagSettings()` on the same `Query` object. That method changes settings on a running session without a restart, and it is only available in streaming input mode:

```typescript
import { query } from "@anthropic-ai/claude-agent-sdk";

const q = query({ prompt: messageStream });

await q.applyFlagSettings({ effortLevel: "xhigh" });
```

Here `messageStream` is your stream of input messages. The new level applies by the next turn.